**Worked Example: Token Counts in a Regular Tool Calling Run**

The Claude Cookbook tutorial on Programmatic Tool Calling (PTC), published November 24, 2025, includes a Python agent running `claude-sonnet-4-6` with regular tool calling on the Claude API. The agent analyzes Q3 travel spending for an engineering team through a mock expense API. Three consecutive responses reported these counts:

| Response | Input | Output | Total |
|---|---|---|---|
| Eight `get_expenses` requests | 2,473 | 497 | 2,970 |
| Six `get_custom_budget` requests | 51,744 | 290 | 52,034 |
| Final analysis | 52,533 | 992 | 53,525 |

**From the first row to the second.** Claude asked for expenses for ENG001 through ENG008. Input then rose by 49,271 tokens, to roughly 21 times its earlier size, once the expense records for eight engineers were in context.

**Inside the second row.** Those 51,744 input tokens produced only 290 output tokens. The message held seven content blocks, one of text and six tool requests, because Claude can ask for several tool calls in a single assistant message. It did not check all eight people. The `get_custom_budget` calls covered ENG001, ENG003, ENG005, ENG006, ENG007 and ENG008, leaving out ENG002 and ENG004. This mock tool reports whether an employee has a custom travel budget; anyone without one falls under the standard $5,000 quarterly limit.

**From the second row to the third.** Input grew by a further 789 tokens and stayed above 50,000. The last two responses together took in 104,277 input tokens.

PTC targets this pattern by having Claude write code that calls the tools in the Code Execution environment and drops irrelevant data before the model reads it.